Forgetting `organization_id` when calling the Access Transparency transparency log (beta) with a parent-organization key fails the request, and so does a malformed value. Other mistakes lead to the same result: an empty or unavailable `anthropic-version`, an unknown query parameter, or an invalid one. Configuration can be the cause too, either because the Compliance API is not enabled, or because it is enabled for your organization but not for its parent while the key covers the whole parent organization. The status code in each case is `400`.